**Fetching one particular version, and why the progress bar has no total**

Jonas, a technical writer, wants the earlier wording of a page that his team built with Claude Code. A developer scripts the download for him, but the script's progress bar cannot show a percentage.

The right call in Anthropic's Compliance API is Download Code Artifact Version Content. An Artifact is a page, site or document made with Claude, and this endpoint takes two path values, one for the Artifact and one for the version:

```
GET /v1/compliance/apps/code/artifacts/{artifact_id}/versions/{version_id}
```

The content of that single version is streamed as the response body. It arrives in chunks, and there is no `Content-Length` header. That explains the progress bar: the script gets no total size from that header. The developer should read chunks until the stream ends and report bytes received so far.